Suppose a pull request touches only files that the repository's Claude Approvals policy doesn't cover. Approvals runs no evaluation in that case, and its check doesn't block the merge. When someone should be reviewing those files, the fix lies in the policy: ask the person who maintains `.claude/approvals.yml` to add coverage for them. On GitHub, the Claude Approvals check reports this state with the title **Nothing ran, not blocking: no file is covered**.